`sora2-i2v`, QuickDesign's Sora 2 Image-to-Video model, works on a discrete duration grid. The QuickDesign skill in the anthropics/claude-plugins-community repository lists the allowed lengths as `4`, `8` and `12` seconds only. In-between values such as 5, 6 or 9 seconds cannot be requested, and the skill advises planning a clip accordingly so that it fits one of the three available lengths.